# Worked Example: What a Churn Analysis Costs in Claude

An analyst uses Claude on claude.ai to work out why customers churned last quarter, and wants to stay within the usage limit. In Chat and Cowork that limit is counted in tokens, small units of text that Claude processes. Reading the analyst's prompt, processing the data files, thinking and writing the answer all draw on it.

The analyst can pick a model and an effort setting. Effort controls how thoroughly Claude works by itself before replying. Lower effort consumes fewer tokens and so less of the limit per task, while higher effort consumes more tokens and more of the limit, and answers more slowly.

**Option 1: a smaller model at high effort.** It finds patterns in the data but doesn't catch that pricing changed mid-quarter, which skews the analysis. The analyst has to follow up and clarify, and the work needs revision.

**Option 2: a frontier model at medium effort.** It recognizes the pricing context automatically, adjusts its analysis and finishes in one pass.

The frontier model costs more per token, yet fewer total rounds give it the lower cost per task. Cost per completed task is the unit that matters more, and it can differ significantly from cost per token. On difficult problems a frontier model's better judgment often makes it the cheaper one per task, since it needs fewer follow-up prompts and redirections.

For anyone thinking of dropping to an older or smaller model to avoid hitting limits, the step to try first is lowering effort on the newer model. At medium or low effort, a frontier model often outperforms an older one set to high or maximum.